Versions are the unit in which Anthropic publishes its zero data retention (ZDR) eligibility list for Claude Platform. Every version is a complete CSV file with its own ID, such as `elst_011CZkZEw1jJdr7oATSiWoB2`, and all of these IDs start with `elst_`. A company checking its customers ("end customers") downloads the file one time per version, not one time per customer. Since the list changes, the arrival of a new version is the moment to check unmatched end customers again.